**The "Standard Command" example**

"Standard Command" is the plugin-dev frontmatter reference's example of a Claude Code slash command with a description and tools. It reviews Git changes. The frontmatter pairs `description` with `allowed-tools: Bash(git:*), Read`, where the filter limits Bash to git commands. The prompt embeds the list of changed files through inline bash execution, an exclamation mark followed by a command in backticks.

```markdown
---
description: Review Git changes
allowed-tools: Bash(git:*), Read
---

Current changes: !`git diff --name-only`

Review each changed file for:
- Code quality
- Potential bugs
- Best practices
```